**Our MCP tunnel connect token leaked. Who makes the replacement, and is one enough?**

*We run a Claude Enterprise MCP tunnel on two clusters, and both used the token that got exposed. I'm the engineer. Do I generate a fresh one myself?*

Creating tokens is the Owner's job (an Owner or Primary Owner of the organization). From the tunnel's page under **Organization settings > Tunnels** in claude.ai, the Owner creates a token under **Connect tokens** for each cluster or host that used the leaked one, so your two clusters need two new tokens. Each token reaches you through your organization's secrets manager. Your part, as the engineer who runs the tunnel stack, is deploying each new token. A cluster or host that used the revoked token stays disconnected until it gets a new one.